No amount is prefilled when a customer chooses how much an app may bill their Claude organization per month during Linked billing approval (Claude API beta). They have two paths: enter the spend cap as whole US dollars, such as 200, or pick **Continue without a limit**, which asks for confirmation. The approval page titles this screen **Set a monthly spend limit**.